A ticketing platform lets its agent check seats freely, while refunds need a manager's yes. With Claude Managed Agents (beta), both are custom tools that the platform runs itself, and each `agent.custom_tool_use` event's `evaluated_permission` decides the path. On `"allow"`, run the tool and send the result. On `"ask"`, confirm first and run it only if approved. On deny, send no result, because the server answers the call itself. In Python, with `call_tool` and `approved_by_user` as the platform's own functions:

```python
def send_result(event):
    client.beta.sessions.events.send(session.id, events=[{
        "type": "user.custom_tool_result",
        "custom_tool_use_id": event.id,
        "content": [{"type": "text", "text": call_tool(event.name, event.input)}],
    }])

with client.beta.sessions.events.stream(session.id) as stream:
    for event in stream:
        match event.type:
            case "agent.custom_tool_use":
                match event.evaluated_permission:
                    case "allow":
                        send_result(event)
                    case "ask":
                        approved = approved_by_user(event.name, event.input)
                        client.beta.sessions.events.send(session.id, events=[{
                            "type": "user.tool_confirmation",
                            "tool_use_id": event.id,
                            "result": "allow" if approved else "deny",
                        }])
                        if approved:
                            send_result(event)
            case "session.status_idle" if event.stop_reason.type != "requires_action":
                break
```

The loop exits on an idle event whose stop reason is not `requires_action`. It doesn't handle dropped streams or restarts.